If a Claude Code cloud session can't reach a host and its environment shows as read-only in the environment selector, the steps for editing your own environments won't apply. The network access change has to come from an Owner, who opens admin settings at https://claude.ai/admin-settings and uses the **Cloud environments** page. This is how network access is changed for an organization-shared environment.